**Legacy versus Deprecated for Claude models**

*In a design review I called one of our Claude models "legacy" and a colleague said "you mean deprecated." Aren't those synonyms?*

Anthropic treats them as two separate stages in a four-stage lifecycle. A Legacy model gets no more updates and might be deprecated in the future. A Deprecated model still functions, but Anthropic no longer recommends it, has named a recommended replacement, and assigns it a retirement date.

The two remaining stages sit at either end. Active describes a model that is fully supported and recommended for use. Retired describes a model that is no longer available, and requests sent to a retired model fail. Of the four, Deprecated is the stage that brings a replacement and a deadline.